**Which TypeScript AWS SDK release deprecated Claude Opus 4.1**

A deprecation marking for the Claude Opus 4.1 model reached Anthropic's TypeScript package for AWS on 2026-06-05. A developer who upgrades from version 0.3.0 and wants to know where that marking came from can trace it to the next release of the AWS SDK package in the `anthropic-sdk-typescript` repository. That release, which flagged Claude Opus 4.1 as deprecated, was version 0.4.0.